Each rubric in the evals of anthropics/k12-teacher-skills is a CSV file with six fields. `ID` is a unique criterion identifier such as `P1` or `R3`. `Bucket` gives the top-level category, and `Criterion` is a short name. `What pass requires` states the specific, scoreable condition that constitutes a pass. `Notes` records rationale or design notes. `Conditional`, if non-empty, names a condition that must be met for the criterion to apply.